To show that a second model earns its fee, the developer of a freight-invoice reconciliation tool needs something to compare against. Her coding agent uses Claude Sonnet 5 as the executor, the model doing the work, and Claude Opus 5 as the advisor that it consults.

Anthropic measured this pairing on its subset of the SWE-bench Pro coding benchmark, and the design can be copied. At default effort, the pairing ran twice, on August 7 and August 8, 2026, as a run and an exact replication. A low-effort pairing ran once, on August 8, 2026. Ten days later, Claude Sonnet 5 ran alone twice at its default effort and scored 77.4%.

That 77.4% is the baseline for both pairings, including the low-effort one. She should likewise run her executor alone on her own tasks and record which effort level the solo baseline used.